Which of the two identifiers belongs in the request? A wedding planning studio's developer is stuck on that while fetching a reception timeline that Claude rewrote over several turns of one claude.ai chat. The assistant message lists this entry:

```json
{
  "id": "claude_artifact_01HqRsTuVwXyZa2BcDeFgH4J",
  "version_id": "claude_artifact_version_01KmNpQrSt3UvWxYz5AbCdEfG"
}
```

The answer is `version_id`. An artifact is a versioned document that the assistant generated or updated. Its `id` stays stable across revisions, and every new version receives a `version_id` of its own. In the Compliance API for Claude Enterprise, Download artifact content and Get artifact metadata both take the `version_id` found in an assistant message's `artifacts` array; the stable `id` is the wrong value to pass.

To collect each draft of the timeline, the developer reads the chat with Get chat messages, gathers the `version_id` values that share one `id`, and requests them one at a time.